**Once after PR creation** and **After every push** are two options of **Review runs**, the per-repository setting that controls when Claude Code Review reviews pull requests. The first starts a review when a pull request is opened, reopened, or marked ready for review. The second starts one on pushes to the pull request branch, which catches new issues as the pull request evolves and auto-resolves threads when flagged issues are fixed. Automatic reviews under either option skip drafts and pull requests from forks.